**My parser takes the first content block as the reasoning and the second as the answer. Is that safe once I switch Claude Opus 4.6 to adaptive thinking?**

That assumption will break. Extended thinking has Claude think at the start of each assistant turn, which is why fixed positions seemed dependable. Adaptive thinking has Claude Opus 4.6 think only when the request calls for it, so some responses contain no thinking block, and the first item could be the answer itself.

Check each block's type instead of its index. In Python:

```python
for block in response.content:
    if block.type == "text":
        print(block.text)
```

This loop prints the answer whether or not thinking came before it. Any other code that expects a thinking block in every Claude API response needs the same update.